The tres-report-analyzer skill, part of the TRES Finance plugin for Claude Code, describes two situations in which it should trigger. In the first, a user uploads a .xlsx file that came from TRES Finance and asks to "analyze", "summarize", "review", "check", "audit", "look at" or "walk me through" the report, or asks "what does this show", "any issues" or "anything interesting". In the second, a user uploads an Excel file and mentions TRES, reconciliation, balances, transactions, cost basis, roll forward or ERP sync.